The Activity Feed of the Compliance API comes second in the order of operations for Access Transparency events. Once an organization's transparency log (beta) exists, and while the organization is enrolled, each event is appended to the log before the feed serves it. Should a fault stop the feed from obtaining the event's `transparency_log_leaf_index`, its position in the log, the feed delays the event instead of serving it without the index. The event is not lost, and it appears with the index after remediation.